**`@` before a file path in `ant messages create`**

The `@` prefix is a feature of the `ant` CLI that auto-encodes binary files as base64. In a YAML request passed to `ant messages create`, which sends a Claude Messages API request, it lets an image block's `data` field name a local file. The source still declares `type: base64` and a media type, as in this fragment of a `user` message's `content`:

```yaml
- type: image
  source:
    type: base64
    media_type: image/jpeg
    data: "@./vision-example.jpg"
```